**Briefing: what separates Planned from Systematic modernization**

Planned and Systematic are the second and third levels of the example maturity model in Anthropic's code modernization playbook. Both describe organizations that modernize legacy code on purpose, but the playbook characterizes them differently in four areas.

*Organization of the work.* A Planned organization runs annual projects that have budgets and timelines and target specific systems. According to the playbook, politics outweighs business value in deciding which systems are selected. A Systematic organization has dedicated teams, standardized processes and clear metrics.

*Reuse.* Planned efforts stay siloed, and each project reinvents the wheel. At the Systematic level, established playbooks guide common patterns, with batch-to-streaming and monolith decomposition given as examples.

*Knowledge of the legacy systems.* Inventories at the Planned level are basic. They cover lines of code, age and criticality, and they lack sophisticated ROI (return on investment) analysis. Systematic organizations keep living inventories that track technical debt scores and modernization readiness. The playbook sums up their coverage as "Every subroutine documented, every dependency mapped."

*Tools and verification.* Some automated conversion tools help Planned teams, but most code translations are still checked by hand. For Systematic teams, AI tools analyze legacy code continuously, documenting business rules and suggesting refactoring, and automated testing ensures compatibility.